**Budgeting for a second-language support bot**

*I manage support for an online shop. Our English Claude chatbot works well, and Brazilian customers are now writing in. Should I ask engineering for a separate Portuguese bot?*

The existing bot can take them on, because one Claude customer support chatbot can serve customers in many languages. Engineering should state the customer's language in the system prompt, where the instruction stays stable on every turn. With the Python SDK and the Messages API:

```python
import anthropic

client = anthropic.Anthropic()
language = "Portuguese (Brazil)"

message = client.messages.create(
    model="claude-opus-5-6",
    max_tokens=1024,
    system=f"You are a shop support agent. Always respond in {language}.",
    messages=[{"role": "user", "content": "Onde está meu pedido?"}],
)

print(message.content)
```

Ask them to evaluate the Portuguese replies too, since performance varies by language.